After forty messages of back-and-forth on a budget forecast in Claude for Work, a finance analyst wants to flag the final answer as excellent. He pictures the rating as a tiny note attached to that single reply.

The thumbs up/down button sends more than that. When someone using an Anthropic commercial product, such as Claude for Work, gives feedback with this button, Anthropic stores the entire related conversation. The stored record includes any content in the conversation, along with custom styles, conversation preferences and model settings. Anthropic keeps it in its secured back-end for up to 5 years.

For the analyst, a thumbs up on the last message means that the whole forecast conversation is stored, including the earlier drafts. He should also know that Anthropic may use such feedback to train its AI models, even though commercial inputs and outputs are not used for training by default.